Priya maintains a bookkeeping tool whose agent runs every night on a cron schedule. To see which nights it fired, she has been writing her own log file, and the file has gaps. Claude Managed Agents (beta) on the Claude API already holds that history. A deployment is the setup that fires her agent, and its firings are recorded as deployment runs. The List Deployment Runs endpoint, `GET /v1/deployment_runs`, returns those records:

```bash
curl https://api.anthropic.com/v1/deployment_runs \
    -H 'anthropic-version: 2026-10-21' \
    -H 'anthropic-beta: managed-agents-2026-04-01' \
    -H "Authorization: Bearer $ANTHROPIC_API_KEY"
```

The response has two top-level fields. `data` is an array of `BetaManagedAgentsDeploymentRun` objects, one per run. `next_page` is an opaque cursor for fetching further results, and it is null once nothing remains. Priya can read her nightly history from `data` and retire the log file.